**Troubleshooting: Claude's report on an async tool call never reaches the user**

*Symptom.* An application on the Claude API runs two async tool calls, meaning calls whose work continues after a `running` result. One finishes, and Claude calls the `wait` tool to pause for the other. The user sees nothing about the finished call, and the response contains an empty `thinking` block.

*Cause.* A report followed by `wait` counts as text written before a tool call. On some Claude models, such text can be returned as a `thinking` block and not as a `text` block. With `thinking.display` at its default on those models, that block has nothing in it, so there is nothing to display.

*Fix.* Give Claude a send-to-user tool, a tool whose job is to deliver a message to the user. Declare it in `tools` from the first request, the same way the wait tool is declared. In the system prompt, instruct Claude to use it for these reports, and to answer in ordinary text whenever no call is running.

*What to expect afterward.* The tool raises the odds that a report or reply gets through, and so does answering wait calls with the recommended text, `A result arrived.` Neither is a guarantee, since Claude remains able to write text and then call `wait`. On Claude Fable 5, the recommended text has less effect than it has on the other models.

*Related symptom.* If Claude calls `wait` after a job has already finished, look at the final result. A `completed` result with no `content` passes the API's checks, but Claude might then wait for further output. Where an earlier running result delivered the last of the output, close the call with a short line such as `Job 12 has finished.`